The reference for the breakdown-diagnosis skill in Claude for Manufacturing names three shapes to look for in sensor data recorded before a machine failure, with what each typically means. A steady climb points to progressive wear in something like a bearing, tool or belt. A step change suggests that something discrete happened: a part let go, a setting changed, or a fixture moved. An excursion that recovered indicates an intermittent fault, which the reference calls the hardest kind to catch and the most valuable to have caught.